**Bare mode and system prompt recording**

Bare mode is a way of starting Claude Code, selected by passing `--bare` through the Claude Agent SDK's `extraArgs` or by setting `CLAUDE_CODE_SIMPLE=1`. Outside of cloud sessions it changes the default for system prompt recording, the behavior in which Claude Code reuses a session's first system prompt until compaction. In bare mode, recording stays off unless the system prompt's object form sets `snapshot: true`:

```typescript
systemPrompt: { type: "preset", preset: "claude_code", snapshot: true }
```